**Copying `os.environ` without leaking the key**

A Python host that polls for self-hosted Claude Managed Agents (beta) has the environment key among its own variables, so `env = os.environ | {...}` contains it too. The sandbox stays clear of it because only five names are passed with `-e`: `ANTHROPIC_ENVIRONMENT_ID`, `ANTHROPIC_WORK_ID`, `ANTHROPIC_SESSION_ID`, `ANTHROPIC_WORK_SECRET`, and, when set on the host, `ANTHROPIC_BASE_URL`. Any other launcher has to respect the same limit, keeping out both the environment key and your API key. With the five names in a tuple called `SANDBOX_ENV`, the container starts through `asyncio.create_subprocess_exec`:

```python
forward = [arg for name in SANDBOX_ENV for arg in ("-e", name)]
launcher = await asyncio.create_subprocess_exec("docker", "run", "--rm", "--detach", *forward, "your-image", env=env)
await launcher.wait()
```